**Comparing a Java message's type with `JsonValue.from`**

Testing whether a beta Managed Agents object has the type `agent.message` means comparing two `com.anthropic.core.JsonValue` objects in v3 of the Claude Java SDK. Wrap the string and compare it with the field:

```java
if (message._type().equals(JsonValue.from("agent.message"))) {}
```

When the goal is to find which variant a union holds, keep using its visitor or its `is*()` and `as*()` methods, since the upgrade to API version `2026-10-21` leaves them alone. The accessor in the comparison above is `_type()`, which takes over from the removed `type()`.